**Which requests, and what to do with them: adding a Claude Tag entry**

Two decisions go into every new Claude Tag domain entry, and neither can be omitted. Whether to permit or stop traffic is the `action` object, holding `{"type": "allow"}` or `{"type": "block"}`. Which requests are affected is the `match` object.

```json
{
  "match": {"hosts": ["*.example.com"]},
  "action": {"type": "block"}
}
```

Rust calls the selector `request_match`, and C# and Go capitalize the pair as `Match` and `Action`. Error messages from the Claude Tag API (Claude Enterprise only, beta) refer to the resulting entry as a Bundle Domain.